**Q: We're shipping a Claude Managed Agents client to real users. Should we rely on the SDK's helper for custom tool calls or write the event loop ourselves?**

For a client that real users depend on, the choice turns on approvals, call length and language. Use the SDK's session tool runner when no custom tool call needs approval. It skips denied and closed calls, serves subagents, reconnects and retries its sends.

Write your own loop, starting from the reference custom tool loop provided for Python and TypeScript, in any of these cases:

- Your tools use approvals, through the `auto` or `always_ask` permission policy.
- Calls take longer than the runner's limit of 325 seconds (adjustable in Go with `ToolTimeout`).
- You work in a language other than Python, TypeScript or Go, the three SDKs that have the runner.